**What's a "project" in the Claude Code part of the mobile app? I've got a bunch of related things going on for one launch and I lose track of them.**

A Claude Code project is a conversation in which Claude coordinates several threads of work in parallel and reports back to you on them. You can open one from the Claude app on iOS or Android. It suits your case well: pick a project when you have an ongoing stream of related work instead of one isolated task, and you want to see which threads have finished and which are waiting on you. Projects are in the cloud, so they remain an option while your computer is switched off.